# Onboarding brief for administrators of an EFS bucket

You now administer a bucket that holds customer-owned storage for Enterprise Frontier Safeguards (EFS, in beta). Several routine storage habits don't apply to it.

**Know which cloud you have.** In Google Cloud Storage, the bucket's own lifecycle rules delete each Sealed Safety Data object after it's 28 days old. Leave those rules unchanged. In Amazon S3, the bucket is versioned, and lifecycle rules permanently remove an old version at least 3 days after the delete. The remaining points concern S3.

**Anthropic can't reconfigure the bucket.** Its roles have no power over the bucket policy, versioning, or the lifecycle rules. The policy includes `NobodyHardDeletesSlabVersions`, the statement that guards object versions under `slab/`.

**You have one lifecycle control.** Adjust the rules only by setting `ReviewExpiryDays`. If a standard baseline would turn on S3 Object Lock, or add a lifecycle rule that expires or archives objects, exclude this bucket from it. Either change makes the bucket fail **Test setup** and the check that Anthropic runs once a day.

**Don't tidy up.** Leave the objects that Anthropic writes as they are. While a workspace uses the bucket, that includes leftovers under `slab/`, `slab-manifest/`, and `media/` that no lifecycle rule clears. If you can't keep them, contact your Anthropic account team. The exception is when you're deleting the storage destination, Anthropic's record of the bucket, which has its own cleanup steps.

**Look one level down.** If the bucket uses `safeguards-data/`, prefixes such as `slab/` and `media/` beneath it get the same removal behavior and the same version protection as those at the top.